**`hold_error()` and the causes it reports**

`hold_error(connection_id, reason)` builds the `RefreshOnHoldError` in Anthropic's Python refresh sample for Linked billing (Claude Platform OAuth, beta). Its message names the connection and one cause: the stored hold reason, "A refresh got no usable answer.", "Two refreshes got no answer.", "The second refresh failed.", "The refresh returned invalid_grant.", or new tokens that could not be saved. Whatever the cause, don't catch the error to retry, because resending the refresh token can end the customer's link.

```python
raise hold_error(connection_id, "The refresh returned invalid_grant.")
raise hold_error(connection_id, f"Reason: {tokens.hold_reason}.")
```